**Permission policies and async tools in Claude Managed Agents**

Permission policies in Claude Managed Agents (beta, header `managed-agents-2026-04-01`) still apply when the agent uses async tools, meaning that it calls its tools from scripts. The policy is applied to each individual call that a script makes. When a call needs confirmation, it does not start until you allow it. The wait is narrow: only the code that needs that call's result has to pause for it.